# Troubleshooting: RBAC activities that look wrong in the Compliance API

These entries apply to `GET /v1/compliance/activities`, the Compliance API endpoint that lists an organization's activities, and to RBAC (role-based access control) custom roles.

## The same permission shows as added twice

**Cause.** `rbac_role_permission_added` is written once for every permission that a request asks to add, even when the role already held it. A retried request therefore still leaves a complete audit record, and the same permission can appear again.

**What to do.** Read each entry as part of a request, and avoid counting entries as net changes to the role. The mirror type, `rbac_role_permission_removed`, follows the same rule and includes permissions that the role already lacked.

## A grant was logged, and it is unclear whether the capability is active

**Cause.** `rbac_role_grant_updated` captures the admin's change to the role: either a capability grant was requested, or it was removed. Whether the grant is currently in effect on the role is reported separately.

**What to do.** Use this activity as evidence of the admin's action only.

## A role's history seems incomplete

**Cause.** The `activity_types[]` filter leaves out some role types. An admin creating, updating or deleting a custom role yields `rbac_role_created`, `rbac_role_updated` or `rbac_role_deleted`. Attaching the role to a principal or detaching it yields `rbac_role_assigned` or `rbac_role_unassigned`. Three related types have no `rbac_` prefix and are easy to miss: `role_assignment_granted`, `role_assignment_revoked` and `primary_owner_transferred`.

**What to do.** Add the missing types. Keep paging until `has_more` is `false`, since a page can hold fewer than `limit` activities while more remain.